An estimator can only defend a quote's cost basis if the numbers behind it are visible, and a burden rate means little until it is multiplied by hours and shown. For that reason a write-only rate, one that is saved but never displayed, would break quoting. This reasoning is why the Claude for Manufacturing plugin, published in Anthropic's claude-plugins-official repository on GitHub, shows labor and burden rates on internal documents produced by its `quote-build` skill instead of concealing them.